Speed in a measured latency search for a Claude API workload is reported relative to the current setup, called the baseline, as it ran in the same pass. A pass is one interleaved run of several configurations over identical eval tasks. For each lever, that ratio is written with its interval, then the quality figure, then the cost per task. The three items together fill the Result column of the options table, which lists one lever per row.